Scaffolding, debugging, evaluation and credential management are the four areas handled by a collection of slash-command skills for Claude Code. The count given for the collection is "40+". These skills ship as one part of a workflow development toolkit, the plugin listed in the Claude marketplace under the name Output.ai.